**Q: We use a gateway. I export `ANTHROPIC_BASE_URL` and an API key, then dispatch background sessions in Claude Code. I recall the key carrying over but not the URL. Was that fixed?**

Yes, in Claude Code v2.1.203, under specific conditions. A gateway `ANTHROPIC_BASE_URL` exported in the dispatching shell began reaching the sessions dispatched from it into that same directory, when the supervisor shares that gateway environment. The supervisor is what starts and restarts background session processes. Earlier, the URL was dropped while the API key exported alongside it was kept.

v2.1.203 also began applying the dispatching shell's `PATH` to each session's worker. These sessions appear in agent view (`claude agents`), which is in research preview.